**When MCP requests from Claude Code carry trace context**

The value of `ANTHROPIC_BASE_URL` decides whether Claude Code's MCP (Model Context Protocol) requests over `http` or `sse` include trace context by default. If the variable is unset, or if it names the Anthropic API, they do, as long as Claude Code's beta tracing is active. If it points elsewhere, such as a proxy, they don't unless `CLAUDE_CODE_PROPAGATE_TRACEPARENT=1` is set. The context arrives in the W3C `traceparent` header.